**Claude Managed Agents on Amazon Bedrock**

Amazon Bedrock offers Claude Managed Agents in beta, and on this platform AWS is the operator of the service. The agent's built-in tools execute in one of two places: your own AWS account or your own machine. To configure where those tools run, follow the documentation that AWS publishes.